A school's ed-tech lead is checking a lesson data file that Claude drafted and needs to know which part should have been written first and what must be in it.

Anthropic's k12-lesson-differentiation skill has Claude begin `differentiation.json`, the baseline for the teacher plan and three tier worksheets, with the `shared` block, the registry of content the documents pull from. Four identity fields are required and one is optional:

```
shared:
  subject, grade, standard_code, standard_text        (required identity)
  duration?
```

`standard_text` holds the standard verbatim. The block also registers each tier task under its own key (`t1`, `t2`, …) and the exit ticket as `exit_ticket`, along with composed blocks for vocabulary, sentence supports and misconceptions. The lead can check the file against that list, since the four documents draw their common content from it.